Reading the JSON bodies of a Claude Messages API tool loop means examining the requests your code sends and the responses Claude returns around a tool call. It is useful in two cases. One is calling the API with no SDK. The other is debugging, when you need to see what your own code is actually sending.